**Storing the connector reference from a request decision**

A data pipeline that copies Claude Enterprise connector request decisions into a warehouse needs a column for the connector each decision concerned. Label that column as a directory connector reference, not as a connector `id` of the kind used in `/v1/organizations/connectors/{connector_id}` (beta Connectors API, not offered with HIPAA readiness enabled). Allow, too, for older identifiers, which can turn up when the decision was made in claude.ai. The value in question is `mcp_server_id`, found on `admin_connector_request_resolved` activities in the Compliance API's Activity Feed.